While reviewing a pull request, Lena notices that a junior engineer uses one variable called `id` for every integration-related call in their Go admin tool. She can't tell which identifier each call is being given.

The Anthropic Go SDK names two different parameters on these beta resources under `client.Beta.Organization`. `Connectors.Get` and `Connectors.RBACRoles.List` take `connectorID`, which fills the path parameter `connector_id`. The single-item methods of `ConnectorRequests` (such as `Get`, `Approve` and `Deny`) and of `ConnectorRequestBlocks` (`Get`, `Set` and `Delete`) take `directoryConnectorID`, which fills `directory_connector_id`. Lena asks for two variables named after the SDK's parameters.

```go
var p1 anthropic.BetaOrganizationConnectorGetParams
connector, err := client.Beta.Organization.Connectors.Get(ctx, connectorID, p1)
// GET /v1/organizations/connectors/{connector_id}

var p2 anthropic.BetaOrganizationConnectorRequestGetParams
req, err := client.Beta.Organization.ConnectorRequests.Get(ctx, directoryConnectorID, p2)
// GET /v1/organizations/connector_requests/{directory_connector_id}
```